**Vocabulary support on every tier**

Students below, at and above proficiency level all receive a bank of discipline-specific terms by default when a social studies lesson is differentiated, and restricting it to the lowest tier is ruled out. The bank supplies vocabulary only; students are not meant to pick their argument or answer from it. This handling of word banks follows rule R8 (UDL) and is noted in the social studies reference file of Anthropic's `k12-lesson-differentiation` skill.